Which outreach is working, and at which step? An advisor building his practice has run several campaigns to find new clients and cannot tell. He also has a thin list of prospects in his CRM. If he uses FINNY, a growth and prospecting platform, its connector in Claude for Financial Advisors covers both matters. Claude for Financial Advisors is Anthropic's suite of connectors, which give Claude access to advisors' providers, and workflow skills. The FINNY connector connects Claude to an advisor's campaign results by channel and sequence step, so he can examine results at both levels. It also lets advisors enrich prospect lists from their CRM or upload new lists directly in Claude, so he can work on his existing list or bring in a fresh one.